An Enterprise Owner who wants only certain custom roles restricted to Sonnet and Haiku models in the new unified Claude experience (Chat and Cowork unified in admin settings) opens each role's Models tab and turns on Efficient mode there. To apply the same restriction to everyone in the organization, the Owner uses the Models page instead. Products other than the unified experience are unaffected by the setting.